A pull request at a concert ticketing company proposes a one-line repair. The seating-chart agent's sandbox code calls Claude with a reseller's key, so the change swaps in a key from the ticketing company's own organization, the one that runs the session.

The reviewer should reject it. Under the Claude API restrictions for cloud sandboxes with `limited` networking in Claude Managed Agents (beta, header `managed-agents-2026-04-01`), another organization's key must not be replaced with an API key or access token from the session's organization.

The supported route has an order to it. First, find the calls that the restrictions affect and move them out of the sandbox. If a call can't be moved, check whether the company can trust the organization that owns the credential, here the reseller's. Keys and tokens from trusted organizations don't count as another organization's, except when a call triggers a Claude Code routine.